Hana leads a sales division and is not an accountant. She sits down with the finance group each quarter to agree on plans, and she wonders whether a tool that connects Claude to the company's planning numbers is meant for someone in her seat or only for specialists.

The Abacum plugin's listing in the Claude marketplace names its audience directly: it is "Built for FP&A and finance teams and the business leaders they plan with." FP&A stands for financial planning and analysis. Hana falls into the last group, as a business leader who plans alongside finance. The analysts who prepare budgets and forecasts in Abacum are the other part of the intended audience. In each case, Claude can only reach what that person's Abacum user can see.